A workload authorization grant in self-hosted Claude Managed Agents, the setup where you run the server, database and sandboxes yourself, identifies the agent and does not identify a user. The grant carries the agent's ID, a tenant ID and a workspace ID. In the documented setup for grants, the tenant ID and the workspace ID are always `default`. If a `wag` vault credential has a scope or an authorization server tenant (`aud_tenant`) set on it, the grant carries those values too.